A quality reviewer opens a trial's data file and needs to know whether it came from the registry and which page backs each value.

In the Clinical Trial Forecast skill from Anthropic's anthropics/life-sciences repository, a record built from web search answers both questions. Such records exist only in runs that may use web search but have no registry connector and no web fetch. The record follows the `trial_record` shape, the layout defined in `reference/schemas.json`, and carries this label:

```
"source": "web search (not the registry)"
```

It has the usual `"fetched_at"` timestamp, which comes from this command:

```
date -u +%Y-%m-%dT%H:%M:%SZ
```

It also has `"field_sources"`, which lists, for each field that was filled, the URL or URLs that state it. The reviewer can follow those addresses to check each value.